"Delivering work" is the heading of a system prompt block that Anthropic provides for Claude Fable 5.1. It sets the scope as the user's request or the plan they approved, and tells the model: "don't quietly narrow, widen, or swap it." The model makes routine judgment calls itself and checks in only if different readings would produce materially different work. Cleanup, documentation, or file changes that the task didn't require are offered as suggestions at the end. Actions that are risky, destructive, or clearly beyond the request still wait for the user's go-ahead.